Reusing one coordinator as a worker for another fails in the Claude Managed Agents beta, and the failure appears at the create or update request for the agent doing the rostering. Setting `workflows: {"type": "disabled"}` on the would-be worker is no workaround, and neither is choosing the other multiagent type. What triggers the validation error is simply that the rostered agent carries a `multiagent` field of its own, which would push delegation past a depth of 1.